The Booking.com plugin is an accommodation search tool listed in the Claude marketplace on claude.com. It lets a user search, compare and find places to stay, such as hotels and homes, directly in Claude. Its marketplace listing carries the short description "Find hotels, homes and more". A user adds the plugin with the listing's "Add to Claude" button, which opens in a new tab.